Tomasz, a backend engineer who works entirely in a terminal, wants Anthropic's toolkit for people who help colleagues adopt Claude Code. It is the Champion Kit plugin, listed in the `claude-plugins-official` marketplace, and one shell command installs it:

```bash
claude plugin install champion-kit@claude-plugins-official
```

If he's already inside a Claude Code session, he can run `/plugin install champion-kit@claude-plugins-official` instead, or browse for it in `/plugin > Discover`. He then starts a new session and types `/champion-kit:`.

Suppose Tomasz has a local copy of the plugin folder and would rather try it before installing anything. For that, he points Claude Code at the directory:

```bash
claude --plugin-dir ./champion-kit
```